When output has to go to someone else without being reformatted first, Anthropic points to what Claude Cowork creates: spreadsheets in Excel whose formulas work, slide decks in PowerPoint, and documents that are already formatted. A user who wants to keep refining the spreadsheets or slides can open them in Claude for Excel or Claude for PowerPoint. The Claude Cowork product guide lists this capability under the label real deliverables.